**Coordinating two people for a tunnel test**

Plan the test of a Claude Enterprise MCP tunnel so that the engineer is ready at a terminal while a member of the organization makes the call, because the log check has to happen within 2 minutes. The member signs in first by finding the connector in their claude.ai connector settings and clicking **Connect**. After signing in, they ask Claude to run one of the connector's tools. The engineer then looks for evidence of the call in the log of the tunnel stack's proxy, `mcp-proxy`.